Google Cloud Billing exports to BigQuery help track Claude Code spend on Google Cloud. The exported data can be filtered to Claude SKUs by model and token type, which puts Claude spend alongside the rest of an organization's cloud and AI spend. A separate end-user usage view lets developers see their own spend, and get usage warnings before they hit a limit, directly in Claude Code.